**Sticky routing, briefly**

Sticky routing is what server-side fallback can do with the rest of a conversation after one request has fallen back. Server-side fallback is the beta Claude Messages API feature that reruns a refused request on another model. For about 1 hour afterward, later requests in that same conversation can be sent directly to the fallback model. The point is to skip a first attempt that would likely be declined again.